**What gets lost when a long agent conversation switches models through server-side fallback? I'm hunting for silent gaps.**

Three things don't reach the new model under this beta (`server-side-fallback-2026-07-01`). A prompt cache belongs to a single model, so the first model's cache goes unread. With preserved thinking, the fallback model answers without any thinking blocks that it's unable to read. Images from MCP tools are omitted once it takes over, and no error flags the omission.

The tooling survives: server tools, the MCP connector, and the advisor tool stay on the request, and the fallback model can call them. Compaction and context editing carry over as well, with one gap: when a summary is declined, no fallback happens for it.